A desktop support specialist cleaned an old test copy of the Claude for Office add-in off a Mac by finding one file, and now she cannot find the matching file on a colleague's Windows laptop. It doesn't exist. The `debug` command of Anthropic's claude-for-msft-365-install plugin explains that a sideloaded manifest, one installed locally without Admin Center deployment, is stored differently per platform.

On macOS it is a file named `<addin-id>.manifest-*.xml` in each app's `Documents/wef` folder, alongside every other add-in.

On Windows it is a registry value under this key:

```
HKCU:\SOFTWARE\Microsoft\Office\16.0\Wef\Developer
```

Windows has no per-add-in file to delete, so the registry value is what she needs to remove. Clearing the Windows `Wef` folder is a different and blunter operation.